**The tunnel certificate API (beta)**

The tunnel certificate API, which is in beta, is how the setup component of the Claude Enterprise MCP tunnel stack adds a certificate authority (CA) to a tunnel. The setup component authenticates that step with a setup token from an Owner, and it can create both the CA and the server certificate. The certificate serves the stack's proxy, `mcp-proxy`, which needs one issued by a CA that the tunnel trusts.